Before requesting credentials, a developer at a semiconductor design house lists what her knowledge-map prototype must pull from Claude: projects, the files in them, artifacts, session transcripts, and which people belong to each group. She assumes that each kind of data needs its own permission.

One scope on Claude's Compliance API covers the whole list. `read:compliance_user_data` applies to the endpoints for chats, messages, files, artifacts, projects, sessions, organization users, user preferences and group members. She should ask for a Compliance Access Key (`sk-ant-api01-...`) created in claude.ai with that scope selected, and send it in the `x-api-key` header.

Selecting the scope at creation matters, since a key's scopes cannot change later. A key without an accepted scope receives a 403 `permission_error`. The groups endpoints themselves fall under a different scope, `read:compliance_org_data`.